After forbidding a recipe site, a meal-kit company's admin tests the rule by asking Claude in Slack to open a page there. Claude returns the contents.

Domain entries in Claude Tag Bundles (API in beta, Claude Enterprise organizations only) act solely on requests that pass through Agent Proxy. In an Anthropic-hosted environment, several kinds of traffic are neither allowed nor blocked by them:

- Pages opened with Claude's fetch tool
- Plain HTTP requests
- Some package installs

The environment's network access setting governs all three, which explains why a fetched page gets past a block entry. Closing the gap takes two controls together: keep the block entry for proxied requests, and also have the channel use an environment that doesn't allow the host. That second step stops the fetch tool and plain HTTP requests from reaching it.